**Why a prompt that passed your tests can fail for users**

A Claude prompt can appear flawless on the developer's own sample inputs and still fail completely once real users arrive, because their usage patterns cannot all be foreseen. In serious applications, this gap often leads to problems in production. Engineers who stop after one or two self-made trials and judge the prompt good enough have fallen into a common testing trap.